**Matching a Claude Desktop on 3P deployment to data processing and purchasing**

Two questions help pick the provider for Claude Desktop on 3P, the Claude Desktop deployment that uses a configured inference provider. First, must AWS be the only data processor? If so, the fit is Amazon Bedrock. Second, is the Claude API bought straight from Anthropic? Then the Claude API deployment applies. The option that fails the first requirement, even though its bill comes through AWS, is Claude Platform on AWS: conversations go to Anthropic under Anthropic's Commercial Terms of Service.